`medium` effort is the level to fall back to on Claude Fable 5.2 whenever an application's evals show that quality holds there. Effort sets the model's amount of thinking, tool calls, turn length in time, and token use. The next level up, `high`, improved scores on most of the coding and knowledge-work evaluations that Anthropic tracks. That improvement has a price: `high` consumes more tokens, and its turns take noticeably longer to complete than turns at `medium`.